Evals that still miss their target after you raise effort on the newest Claude Opus model are a signal to move to a more capable model on Claude Platform. Demanding reasoning and long-horizon agentic work point the same way. The model meant for these cases is Claude Fable 5.2. Review its data retention requirements first, because that check belongs ahead of any trial run.